Owner and Primary Owner are the roles used to manage spend in a Claude Enterprise organization on usage-based billing. Either role can change the organization's spend controls and access all analytics. One task is reserved: only the Primary Owner can turn on the Analytics API, which brings analytics into the organization's own tools as data, and only the Primary Owner can create the key for it.